**`Could not refresh your login: the disk that holds the Claude Code config directory ... is full`**

This Claude Code error means the login refresh failed for lack of space on the disk holding the config directory, `~/.claude` by default.

```text
Could not refresh your login: the disk that holds the Claude Code config directory (~/.claude by default), or your disk quota on it, is full · Delete files you no longer need on that disk, then try again · Signing in again won't help
```

Free space on that disk, then send your message again. For a script, rerun its `claude -p` command. A new sign-in is no help while the disk stays full, because the new login couldn't be saved.